**Handle the size difference before the request or after it**

A large photo and the smaller copy that Claude examines have different pixel grids, and an application using the Claude API must bridge them at some point. Doing it early means computing Claude's target size, uploading an image of exactly those dimensions, and trusting the returned positions as they stand on that upload. Doing it late means uploading the original and multiplying each returned position by original size over resized size. The early route, resizing before sending, is the most reliable; the late route is rescaling what comes back.